**Event dictionary for a Python client of Claude Managed Agents**

Anthropic's reference custom tool loop for Python (Python 3.11 or later, `anthropic` 2.19.0 or later) works through `sessions = AsyncAnthropic(max_retries=10).beta.sessions`. It remembers four things: `seen` (IDs of processed events), `calls` (tool-use events, indexed by event ID), `states` (`allow`, `deny` or `closed` per call) and `tasks` (live asyncio tasks). Only `tasks` is the client's own. The other three come wholly from session events and are reconstructed from `sessions.events.list(session.id)` at each connection.

| Event type | Effect on the loop's state |
|---|---|
| `agent.custom_tool_use`, `agent.tool_use`, `agent.mcp_tool_use` | Stored in `calls` under `event.id` |
| `user.tool_confirmation` | Once processed, its `result` becomes the state of `tool_use_id`, unless a state exists |
| `user.custom_tool_result` | Closes `custom_tool_use_id` |
| `agent.tool_result` | Closes `tool_use_id` |
| `agent.mcp_tool_result` | Closes `mcp_tool_use_id` |
| `session.thread_status_idle` | Drops that thread's calls unless `stop_reason.type` is `requires_action` |
| `session.thread_status_terminated` | Drops that thread's calls |
| `session.status_idle` | Empties `calls` unless `stop_reason.type` is `requires_action` |
| `session.status_terminated`, `session.deleted` | Empties `calls` |

Two rows describe events that the client also writes. A confirmation holds `tool_use_id` and a `result` of `"allow"` or `"deny"`. A custom tool result holds `custom_tool_use_id`, `content` and `is_error`. In both, the ID value is the `id` of the tool-use event, and delivery is by `sessions.events.send(session.id, events=[event])`.

The thread rows match on `session_thread_id`, a field that tool-use events and thread status events share. They exist because a subagent's call that the server closes may leave nothing on this stream except the thread's status.

Removing a call from `calls` has a delayed effect: the next task update cancels its open approval prompt or its running tool.